**No Claude Code binary after omitting npm optional dependencies**

When a project is installed with `npm ci --omit=optional`, or in any other way that leaves out optional dependencies, the Claude Code binary is missing even though the platform is supported. Optional dependencies are how the TypeScript Claude Agent SDK delivers that binary. Reinstalling with optional dependencies included restores it. Alternatively, a native Claude Code install works once the SDK is told where it lives, and the setting for that path is `pathToClaudeCodeExecutable`.